The Claude Cookbook notebook "Manage your organization with the Admin API", published August 26, 2026, onboards a team through `client.beta.organization` in the Anthropic Python SDK. Running it takes a Claude Console organization in which you hold one of three roles: `admin`, `owner`, or `primary_owner`. The Admin API itself, the REST endpoints under `/v1/organizations` for managing users, workspaces and service accounts, isn't available for individual accounts.